The SDK tool runner (beta) for the Claude API can, in older releases, execute a `tool_use` call with incomplete input at the end of a stream helper's final message, so update the SDK. This matters for structured outputs on Claude Opus 5.6 and Claude Sonnet 5.6. Current releases still run such a call through `generate_tool_call_response()` / `generateToolResponse()`, or when the turn is added with `pushMessages()` or `setMessagesParams()`. Separately, `run_tools_eagerly` / `runToolsEagerly` lets a complete call run before the stop.